**Onboarding, strategic questions and finding internal experts with Claude**

Bringing a new team member up to speed, answering a strategic question such as what patterns appear in customer feedback, and quickly finding which colleague to consult on a topic are three uses that Anthropic singled out on October 16, 2025. The company said one Claude feature, which looks across an organization's connected tools, is especially useful for all of them. That feature is enterprise search.